Starting from raw result rows, the developer of a meal-kit substitution emailer begins writing her own per-case scoring loop for a side-by-side results page. Her machine already has `node` installed.

She can skip that loop. In Claude's hillclimb workflow, which tries variants against an eval set in rounds, a hand-written results page is made in a fixed order. First, run the report builder, `build-report.mjs`, which produces `report.html` and writes `trajectory/scores.tsv`. Second, have the page's script take per-case scores from `trajectory/scores.tsv`. This helps her page agree with `report.html`.

One exception exists. With no `node` or `bun` available to run the builder, the per-case scores are computed the same way from `results.jsonl`. In both cases the numbers come from files and are never typed in, and means are taken per case over status-ok reps (repetitions), then over cases.